**Default OAuth metadata discovery in Claude Code**

Claude Code's default OAuth discovery chain locates the authorization details for a remote Model Context Protocol (MCP) server in two steps. The first check is RFC 9728 Protected Resource Metadata, at `/.well-known/oauth-protected-resource`. The fallback is RFC 8414 authorization server metadata, at `/.well-known/oauth-authorization-server`. Custom servers are covered as well: one that returns a `WWW-Authenticate` header pointing to its authorization server receives the same automatic discovery that any other remote server does.